Rosa coordinates a small volunteer team whose work is tracked on a shared board, and she spends much of her day in Claude. She wonders whether she can reach that board from inside Claude instead of keeping it open in a separate window.

If the board in question is the no-cows board, the answer is No Cows, a plugin listed in the Claude plugin marketplace on claude.com. Its listing sums up the plugin as "The no-cows board in Claude." The link between the two is the no-cows MCP connector: the plugin works through that connector to bring the board into Claude. Rosa can find the listing at claude.com/marketplace/plugins/no-cows, and the plugin is installed once by an admin.